Status codes were the only thing a bakery franchise's admin tool kept from each response; headers were thrown away. When removing an old recipe-testing project from claude.ai failed with a server error, the tool simply tried again.

A status code alone cannot settle that decision. The tool uses the Compliance API's Delete project endpoint, available to Claude Enterprise organizations with a Compliance Access Key scoped `delete:compliance_user_data`, on projects in the new projects experience. There, the `x-should-retry: false` response header outranks the status. A 5xx or 429 that carries it is not repeated.

Without the header, the usual handling applies. A 5xx is repeated with backoff, and a 429 is repeated after at least `retry-after` seconds. The developer's fix is to keep the headers, look for `x-should-retry: false` first, and stop when it appears.